A backend engineer named Tomás suspects that one of his saved instruction files is steering Claude Code in an odd direction. To test the idea, he has been renaming those files by hand before each run and renaming them back afterward, and he keeps missing one.

The renaming is unnecessary. Claude Code reads the environment variable `CLAUDE_CODE_DISABLE_CLAUDE_MDS`, and a value of `1` prevents any CLAUDE.md memory file from loading into context. That covers user files, project files, and auto memory files, so it is a broad switch and not a way to skip a single file.

```bash
export CLAUDE_CODE_DISABLE_CLAUDE_MDS="1"
claude
```

Because a variable set in the shell lasts only for that terminal session, Tomás can run his comparison in one terminal without touching the files on disk.